The effort parameter on Claude Opus 4.8 defaults to `high`, and this default holds across all surfaces, including Claude Code and the Messages API. Adaptive thinking on Claude Opus 4.8, when enabled, triggers reasoning only on turns that need it. At the same effort level, Claude Opus 4.8 therefore wastes fewer thinking tokens than Claude Opus 4.7 does.